**Q: What do I actually get to know about each person in a Zoom Video SDK for Web session? Name, host status, whether their mic is off?**

All three are fields of the `Participant` object, which the `user-added`, `user-removed` and `user-updated` events deliver in arrays. It has a numeric `userId`, a `displayName` string and an optional `avatar` string. Four booleans are listed as well: `isHost`, `isManager`, `bVideoOn` and `muted`. The events reference in the partner-built Zoom plugin for Claude shows these fields and notes that the object has more properties, so this list is partial:

```typescript
interface Participant {
  userId: number;
  displayName: string;
  avatar?: string;
  isHost: boolean;
  isManager: boolean;
  bVideoOn: boolean;
  muted: boolean;
  // ... more properties
}
```